Tool calls left over from a model that refused can be present in a response when a Rust agent uses the Claude API's server-side refusal fallbacks, a beta feature. The agent should strip those calls, along with that model's thinking, from `message.content` first, and only then collect calls with `tool_uses()` or append the turn with `add_message()`. Position tells which ones to drop: they precede the `fallback` block, which must be kept. The beta Rust SDK reveals that block through its kind.

```rust
for block in &message.content {
    let is_fallback = block.kind() == "fallback"; // keep this block
    println!("{is_fallback}");
}
```